A graduate student is building a timeline of when language models first showed up inside web search, and she is unsure what belongs at the start. Anthropic's customer story on You.com offers an entry for 2021. It states that You.com became the first to integrate large language models (LLMs) into a search context that year. The starting point was narrow: code generation for developer queries. For her timeline, the student can record the year, 2021, the company, You.com, and the initial use, generating code for developers' searches, while crediting the "first" claim to Anthropic's story. The same story says You.com has since grown from those search engine origins into a broader productivity engine.